Zero data retention (ZDR) eligibility is listed for PDF support, the Claude Platform feature through which Claude reads the text, pictures, charts, and tables in PDF files, and the listed value is "eligible." That value comes with a qualification: restrictions apply to Covered Models. The eligibility should therefore not be read as unconditional for every model, and the Covered Models restrictions need to be checked alongside it.